**I've wired up a few SDKs before, and I'm unsure where login and listener registration fall in a Zoom Contact Center integration. What order should startup follow?**

The Contact Center Web preflight runbook in the partner-built Zoom plugin, from Anthropic's knowledge-work-plugins repository, gives four steps:

1. Initialize the SDK context early.
2. Get the channel service, and register listeners or delegates before taking any actions.
3. Authenticate or log in where that is required.
4. Start or fetch the channel UI, and handle engagement status transitions.

Listener registration therefore comes second, ahead of both authentication and the channel UI. The login step is conditional and applies only where the integration requires it.